**Our background worker builds one transport and uses it for both Claude calls and an internal billing API. Editing imports file by file for `anthropic` Python SDK 1.x is getting tangled. Am I on the wrong path?**

For that design, the process-wide alias is the better tool. SDK 1.x needs the HTTP objects you pass it to come from `httpx2`, a fork of `httpx`. When an application shares clients, transports or exception types between the SDK and other `httpx` code, prefer `httpx2.alias_httpx()` to per-file edits. It makes `import httpx` and `import httpcore` resolve to `httpx2` and `httpcore2` throughout the process.

The same choice applies if you depend on tooling that patches `httpx` itself, such as tracing or APM instrumentation and HTTP mocking. Place the call at the top of the entry point, before anything imports `httpx` or `httpcore`. It is for applications, never libraries.